Task budgets are a beta feature of the Claude API for giving a model an explicit budget, and they work only on models that support them. They are separate from context awareness, in which the API injects tags reporting context window capacity. Those tags go to Claude Sonnet 4.5 and Claude Haiku 4.5, and no other Claude model receives them.